An engineering manager's teams work in Atlassian tools all day. He would like Claude to support those workflows for everyone, but no developer has spare time to build anything custom.

Partner-built skills remove the need to build. A skill is a repeatable workflow taught to Claude, and the Claude skills directory at claude.com/connectors holds a growing collection made by partners such as Atlassian, Notion, Canva and Figma. An admin can provision these partner skills across the organization, which gives teams immediate access to workflows for tools they already use without any custom development. The manager therefore asks his Claude admin to pick the relevant skills and provision them through Admin Settings, a capability of the Team and Enterprise plans. Provisioned skills arrive enabled by default for all users.